**Do all the sort fields on the Claude users analytics endpoint work in every request? I'd like to sort by last activity, sometimes within one project.**

Some have conditions. On `GET /v1/organizations/analytics/users` (List User Activity, beta, Claude Enterprise, `read:analytics` key), `order_by=last_activity_date` can be used only with `starting_date`, so it needs a date range, not a single `date`. The `chat_cowork_unified_metrics` sort values work only where Chat and Cowork unified is available.

A `project_id` filter narrows the choice further. The only metrics supported for sorting are then `chat_metrics.message_count`, `chat_cowork_unified_metrics.chat.message_count` and `last_activity_date`. Your case fits within those limits:

```
GET /v1/organizations/analytics/users?starting_date=2026-03-01&filter[]=project_id:{id}&order_by=last_activity_date
```